An organization that runs several workspaces on the Claude API sometimes has to trace a call back to the workspace it counted against. The answer depends on the credential: the request's API key or access token resolves to a workspace, and the response reports that workspace's ID. The value is returned in the `anthropic-workspace-id` response header.